A systems administrator named Tomasz has inherited a server setup from a colleague who left. One piece of software on it is unfamiliar to him, and he needs to learn how to set it up on a new machine, keep it running, and work out what is wrong when it misbehaves.

The software is CrowdSec, and the Claude marketplace has a plugin for it. Plugins are offered there as a way to bring the tools you already use into every Claude conversation. The CrowdSec listing describes an operational skill for installing, configuring, operating and debugging CrowdSec, which matches the jobs in front of Tomasz. The CrowdSec areas that it names include cscli, LAPI/CAPI, the hub and bouncers. Tomasz can find the entry among the 2453 plugins listed at claude.com/marketplace/plugins.